Rejecting an option combination that a program used to accept breaks compatibility, and the decision to accept that cost rests with the user. So the fix still gets written, but the report labels it as a compatibility break for the user to weigh. Apart from such marked breaks, no fix may alter how any valid configuration behaves. These rules govern fix design in the Configuration Interaction Audit, part of the Claude Security plugin for Claude Code.